A script that handles claimed work for a self-hosted Claude Managed Agents environment (beta) gets four environment variables from the `ant` CLI poller. This applies when the script is passed to `ant beta:worker poll` with `--on-work`. The environment and its key come through as `ANTHROPIC_ENVIRONMENT_ID` and `ANTHROPIC_ENVIRONMENT_KEY`. To identify the claimed item and the session it represents, read `ANTHROPIC_WORK_ID` and `ANTHROPIC_SESSION_ID`, which the poller sets itself.

```bash
#!/bin/bash
echo "Environment: $ANTHROPIC_ENVIRONMENT_ID"
echo "Session: $ANTHROPIC_SESSION_ID"
echo "Work item: $ANTHROPIC_WORK_ID"
```